`IClosedCaptionController` is the Zoom Meeting SDK interface that provides two related caption features, according to the Windows captions guide in the partner-built Zoom plugin for Claude. The first is manual closed captions, in which the host assigns someone to type the captions by hand. The second is live transcription, which is automatic speech-to-text with optional translation. The guide states that both features support multi-language translation when it is enabled.